A community theater has an agent build lighting cue sheets, and the stage manager's screen shows only a spinner while a draft is checked. The developer wants three states: check started, still checking, check done.

Outcomes in Claude Managed Agents (beta) report those stages. An outcome is a task plus a rubric, sent as a `user.define_outcome` event, and a separate grader scores each iteration of the agent's work. One grading pass emits these events in order:

1. `span.outcome_evaluation_start`, when the grader begins scoring an iteration.
2. `span.outcome_evaluation_ongoing`, a heartbeat while the grader runs.
3. `span.outcome_evaluation_end`, when the grader finishes that iteration.

Each event maps to one state on the screen. The end event covers a single iteration, so a `result` of `needs_revision` means that the agent starts another iteration and the cue sheet is still in progress.